**Q: Somebody on my team is convinced cloud sandboxes went generally available for the newer models like `claude-sonnet-5-6`, so we could drop the beta header. True?**

That's mistaken. Cloud sandboxes in Claude Managed Agents are in beta on every model, and `claude-sonnet-5-6` is no exception. A cloud sandbox is the isolated Linux container each session receives from a `type: cloud` environment.

Because the feature is beta, the required beta header stays in place: `managed-agents-2026-04-01`. Your choice of model changes neither the beta status nor the header. The Python SDK reflects the same status, with these calls living under `client.beta`:

```python
session = client.beta.sessions.create(
    agent=agent.id,
    environment_id=environment.id,
)
```